Every spring, Helen, treasurer of a community rowing club, prepares for the annual meeting from last year's budget workbook and the slide deck that her predecessor presented. The workbook is in an older format, one newer copy has a slightly different extension, and the deck dates back several years. She isn't sure an assistant could read any of it.

Anthropic's Claude product overview page lists both kinds of file among those Claude can understand. For spreadsheets it names Excel files with the extensions .xlsx, .xls and .xlsm. For presentations it names PowerPoint files with the extensions .pptx and .ppt. Helen can compare her files' extensions against those five. An old .xls budget, an .xlsm copy and a .ppt deck all appear on the list, so she can give them to Claude as they are.